At most 2,500 words are allowed for a trial's analysis document in the Clinical Trial Forecast skill. The opening line is a title that gives, in order, the NCT id, the acronym, the asset with its mechanism in parentheses, the sponsor, the phase and the status, each separated by a middle dot (·). Both the word limit and the title format apply to the output named `analysis_markdown` and are set by the `trial_checklist_condense` prompt.